**Q: This is my first contribution. I'd like to add a small sample script to the anthropic-sdk-typescript repository and try it out. What are the steps?**

Create a file in the `examples/` directory of the Anthropic SDK for TypeScript repository, named `examples/<your-example>.ts`. Give it this shebang, the line that names the program used to run the script:

```ts
#!/usr/bin/env node
```

Next, mark the file executable, build the SDK, and run the example against the API:

```sh
$ chmod +x examples/<your-example>.ts
$ pnpm build
$ node examples/<your-example>.ts
```

The last command hands a `.ts` file straight to `node`; the repository's CONTRIBUTING.md notes that Node.js 22.18 or later runs TypeScript files directly. The build step comes first because the example imports the package by name, which resolves to the built output.